Async tools in Claude Managed Agents (beta) let the agent continue while its tool calls run, but they don't remove time limits. Each call keeps its time limit in a session with async tools. The exception is a call that runs as an MCP Task, which this rule doesn't cover.